**Confirmation code that waits for idle can leave calls unanswered**

A client that approves tools only after its Claude Managed Agents (beta) session goes idle may leave a call waiting. With async tools in the session, or with workflow runs open, approval can be pending while the status still reads `running`. Trigger on the tool call event instead, as in this Python fragment, which decides with your own `approved_by_user` function:

```python
case "agent.custom_tool_use":
    if event.evaluated_permission == "ask":
        approved = approved_by_user(event.name, event.input)
        client.beta.sessions.events.send(
            session.id,
            events=[
                {
                    "type": "user.tool_confirmation",
                    "tool_use_id": event.id,
                    "result": "allow" if approved else "deny",
                },
            ],
        )
```

An allowed custom call still needs your `user.custom_tool_result`. Treat `agent.tool_use` and `agent.mcp_tool_use` events the same way, answering immediately when `evaluated_permission` is `ask`.